**Are the Applied AI sessions in Claude Startups one-on-one calls with an Anthropic engineer?**

No, they are live group sessions. Applied AI sessions are held for members of Claude Startups, Anthropic's program for early-stage founders, and they run every other week in a webinar format. Each session covers a topic and includes an AMA (an ask-me-anything segment) with Anthropic's Applied AI team, which is where members can put their questions to the team. Members get a link to register in two places: by email and in the Claude Startups portal.